For an RFP (request for proposal), the proposal-builder skill in Anthropic's Small Business plugin directs Claude, through its gotchas file, to run a go/no-go check before drafting anything. The check asks whether the owner meets the mandatory qualifications, such as an insurance requirement. The file's example reads:

```
Go/no-go: requires a USD 2M umbrella, you carry USD 1M. Disqualifying unless you
can bind more before the 8th. Worth checking before I write the rest?
```

A full RFP response is an evening of work, the file says, and it is wasted if the owner is disqualified.